The approval prompt in Claude Code's manual mode, the mode where Claude asks before changing a file, appears whenever Claude proposes a change. It shows a diff of the change along with three choices:

- **Yes** applies this single change.
- **Yes, and don't ask again for edits** auto-approves file edits for the remainder of the session.
- **No** rejects the change and lets the user explain why.